**Inside a Claude Code session I typed /ultrareview and it refused, saying the session started without asking whether I trust the folder. How do I get asked?**

Start a new session with the `IS_DEMO` environment setting removed. Both `/ultrareview` and `/code-review ultra` can stop with this message in a session:

```text
Ultrareview did not start: "<folder>" is not trusted, and this session started without asking whether you trust it
```

The folder has no trust, and the current session began without showing the question that would grant it. To recover:

1. Start `claude` in that folder without `IS_DEMO` set.
2. Accept the workspace trust dialog.
3. Run `/ultrareview` or `/code-review ultra` in the new session.